An engineer maintaining a freight-tracking backend has a hand-written HTTP layer that signs every outbound AWS call. To add Claude-generated delay summaries, she needs two details: which address the calls go to and which name belongs in the signature.

Claude Platform on AWS, the Anthropic-operated way to reach Claude through AWS infrastructure, uses one endpoint pattern, with the AWS region filled in at `{region}`:

```
https://aws-external-anthropic.{region}.api.aws/v1/...
```

Requests are signed with SigV4, the AWS request-signing scheme, and the service name for that signature is `aws-external-anthropic`. The same string appears at the start of the hostname.

Her signing code therefore targets that host for her region and uses `aws-external-anthropic` as the service name. She can also use an SDK client such as Go's `anthropicaws.NewClient(ctx, anthropicaws.ClientConfig{})`, which resolves AWS credentials through the standard chain and needs `AWS_REGION` and `ANTHROPIC_AWS_WORKSPACE_ID`, or their constructor equivalents.